**Interrupt-paused workflow runs**

An interrupt-paused run is a dynamic workflow run in Claude Managed Agents (beta) that stopped advancing because the client interrupted the session. Pausing does not close it. A run counts as open from `workflow_run.created` until `workflow_run.status_ended`, and the pause falls between those two events. Because the session's work is done only when no run is open, a client must not report completion for as long as such a run stays paused.